While a teacher is driving home, a draft of the next day's lesson plan can be taking shape, complete with built-in supports for students who are English language learners. Claude writes that draft as one step of a daily routine that also reviews the day's lesson and coaches the teacher on it. Scheduled routines of this kind, which run without the teacher present, are part of Claude for Teachers.